A difference from baseline that falls within noise gets no heat tint in a hillclimb `report.html`; the cell stays neutral. The underlying per-case figures are still kept so they can be audited. Look them up by split and then by metric id in `Variant.paired`, which the hillclimb/v2 `state.json` types as `{ [split]: { [metric_id]: PairedDelta } }`. Each `PairedDelta` is a paired per-case comparison against the baseline, and its `significant` property gates the tinting.